**Q: I found a lead through Prospector, so they aren't saved in Common Room yet. I assume the compose-outreach skill can't enroll them in a sequence until they are?**

A: Correct. In the Common Room plugin's compose-outreach skill, enrollment needs a Common Room contact ID, so the first check in the enrollment step is whether the contact is saved. If the target came from Prospector, as yours did, or from a web search, the skill has Claude offer to save them first with the `commonroom_create_object` tool. That check comes before Claude picks a sequence, reconciles the messages or enrolls anyone, and the whole enrollment step runs only when you ask to send or enroll.